A Ruby scheduling tool for music teachers reads two secrets from its settings and passes both when connecting to the Claude API. It ran for a year, and after a gem upgrade it raises at boot.

```ruby
# Raises ArgumentError
Anthropic::Client.new(api_key: api_key, auth_token: auth_token)

# Works
Anthropic::Client.new(api_key: api_key)
```

In the Anthropic Ruby SDK release for API version `2026-10-21`, the credential arguments are `api_key:`, `auth_token:`, `credentials:`, and `config:`. Passing two or more raises `ArgumentError`, and a `nil` argument counts as not passed. Earlier versions raised only for `credentials:` combined with `config:`. Otherwise they sent the key if there was one, or the token if not, so this app's token was being ignored all along.

With exactly one argument, the client uses it and never falls back to the environment or a profile on disk. The platform clients keep their own rules.